**Reference: The 17 Tools of the Productive Connector for Claude**

The Productive connector links Claude to a workspace on Productive, an agency management platform. Its Claude marketplace listing names 17 tools. Sorted by their names, they fall into three groups.

Seven tools carry the word "resource" in their names:

```
create_resource
update_resource
delete_resource
describe_resource
load_resource
query_resources
search_resource
```

Note the spelling: `query_resources` is plural, and the other six use the singular.

Two tools are named for reports:

```
describe_report
query_report
```

The remaining eight are:

```
get_current_person_and_organization
load_skills
perform_action
productive_domain
read_file_from_url
search_organization_data
search_project_data
search_records
```

Seven, two and eight add up to the full set of 17.

The listing presents the tools as a list of names and describes the connector's abilities separately, by area of work. Reporting is one such area: the connector can query reports across budgets, time, financials, projects and people. Docs is another, in which the connector can create, edit and delete both pages and comments. No tool on the list has "page" or "comment" in its name, and the two report tools are not divided by subject, even though the reporting area spans five subjects.